Key Vault Crypto Service Encryption User is the Azure role that gives Anthropic access to a customer-managed encryption key (CMEK) for Claude. It lets Anthropic's application read the key's metadata and use the key to wrap and unwrap other keys. In the Azure portal, open the key itself, not the vault. Select its **Access control (IAM)** tab, click **Add > Add role assignment**, choose the role, and select the `anthropic-cmek-client-us` service principal as the member.